**Editing pass: four sentences to fix in an internal wiki page about Claude data controls**

Each draft sentence below concerns Anthropic Human Review, the step in which people at Anthropic can review what automated safety monitoring finds.

**Draft:** "To turn off human review, we have to host the storage ourselves."
**Fix:** That depends on the platform. On Claude Platform, the Enterprise Data Controls beta turns review off while storage remains Anthropic-managed. On Claude Platform on AWS and on Claude Models on Google Cloud (Anthropic managed), the only way is Enterprise Frontier Safeguards (EFS), the program for bringing your own storage and doing your own review.

**Draft:** "Each program has its own sign-up."
**Fix:** Eligible enterprise organizations on Claude Platform get both by accepting the terms on the Claude Console's Programs page, platform.claude.com/settings/programs. Add that Enterprise Data Controls is available under the agreement with Anthropic, for example the Internal use only terms, the Commercial Terms of Service, and the Service Specific Terms.

**Draft:** "With review on, any Anthropic employee may look at monitoring findings."
**Fix:** Only a small, specialized team of approved reviewers reviews them, and only while review is on. The types of reasons for which Anthropic would access content are given by Access Transparency reason codes.

**Draft:** "Access Transparency logs all access to all of our data."
**Fix:** It records views by people at Anthropic, as an `anthropic_access` event for each view, and only where the access falls within its coverage. Some data in an organization lies outside that coverage, so the word "all" has to go.